On the shared workstation where Gareth analyses survey data, his home folder is a link to a larger disk. He told Claude Code that commands may write to `~/work`, yet every attempt to save results there still fails.

This is a limitation of Claude Code's Bash sandboxing, which runs Claude's shell commands in a sandbox that restricts writes. When the path to the home directory goes through a symlink, sandboxed commands can't write to `~/` paths allowed with `allowWrite`, `permissions.additionalDirectories`, or an `Edit` rule.

On Claude Code v2.1.341 or later, the CLI warns about it:

```
Sandboxed commands can't write through your symlinked home folder
```

Running `/status` in a CLI session lists the affected paths. The fix is to keep the `~/` entries and add real paths beside them, with deny entries updated before allowed paths.